`claude_code_runner_pool_created`, `claude_code_runner_pool_updated` and `claude_code_runner_pool_deleted` are Claude Compliance API activity types for the creation, settings changes and deletion of a Claude Code self-hosted runner pool. `claude_code_runner_pool_session_queue_updated` records an admin changing a session's position in its pool's queue: requeuing it onto a different runner, dismissing it from the queue, or re-admitting it for another runner provisioning attempt. All four come from `GET /v1/compliance/activities`.